**The `refunds` example entry for `skills/list`**

The `refunds` entry in SEP-2640, the Model Context Protocol (MCP) Skills Extension proposal created on 2026-04-23 (Final, historical record), shows the pattern for one item of a `skills/list` result, which enumerates a server's skills. Its `resources` array lists `SKILL.md`, the skill's main instruction file, next to the supporting file `examples/email.md`. The digests are abbreviated.

```json
{
  "uri": "skill://acme/billing/refunds/SKILL.md",
  "frontmatter": {
    "name": "refunds",
    "description": "Process customer refund requests per company policy",
    "license": "Apache-2.0"
  },
  "resources": [
    {
      "uri": "skill://acme/billing/refunds/SKILL.md",
      "digest": "sha256:b2c3d4e5...",
      "size": 3871
    },
    {
      "uri": "skill://acme/billing/refunds/examples/email.md",
      "digest": "sha256:c3d4e5f6...",
      "size": 962
    }
  ]
}
```